**Q: Our app switches Claude models partway through a conversation. After our preserved-thinking fixes, the eval still shows model-check entries. Did we miss the zero target?**

Those entries alone do not mean a miss. The Claude API applies two separate checks to thinking blocks on models with preserved thinking, such as Claude Fable 5.1. One requires the conversation you send to match what the block's `signature` recorded; failures appear as `prefix_binding_mismatch` entries. The other, the model check, decides whether the current model can read the block at all, and relates to switching models mid-conversation.

Arm 3 of the three-arm protocol, the fixed harness run with `drop_block` set in the eval runner, aims for zero `prefix_binding_mismatch` entries and a score within noise of the baseline. Count model-check entries separately; they are outside that zero.